The Avanquest PDF API Extension is a Claude marketplace plugin whose tools include four for protecting, unlocking, watermarking and signing PDFs. In that order, they are:

```
pdf_password_protect
pdf_unlock
pdf_add_watermark
sign_pdf
```

The signing tool is named `sign_pdf`, with the verb first, whereas the other three start with `pdf_`. Claude Desktop reaches all four through the Avanquest PDF API, to which the extension connects as an MCP (Model Context Protocol) server.